**Checklist: preparing a branch that upgrades the Anthropic TypeScript SDK to 1.0.0**

Use this list when a project on an earlier release of `@anthropic-ai/sdk` is moving to 1.0.0 and a developer wants to debug some Claude API calls from a browser on their own machine.

**1. State the API version change in the pull request.** Each request to the Claude API uses an API version, and this SDK fixes it by major version: requests use whichever API version was current when that major version came out. Version 1.0.0 is the first on `2026-10-21`.

**2. Confirm that the upgrade is the right mechanism.** It is. Installing a new major version of the package is how a TypeScript project reaches a newer API version.

**3. Search for reliance on internals.** Look for code that touches parts of the library that are technically public but not documented or intended for external use. Such internals may change even in later minor versions.

**4. Plan to review minor upgrades too.** The package takes backward compatibility seriously and generally follows SemVer (Semantic Versioning). A minor version may still include a breaking change that isn't expected to affect the vast majority of users in practice.

**5. Create a suitable key for local browser debugging.** Make it a Developer API key, scope it to one workspace that contains no production data, and choose a short expiration while creating it. Browser support is off by default and is enabled with the client option `dangerouslyAllowBrowser: true`.

**6. Keep browser calls out of the shipped code.** The deployed application calls the Claude API from its own back end.